**Q: Why ship computer use before it's reliable?**

Anthropic's stated reason was to learn from an early release. Computer use, which lets Claude in Claude Cowork and Claude Code complete tasks by pointing, clicking and navigating your screen, came out as a research preview, and Anthropic acknowledged that it wouldn't always work perfectly. The company wrote: "We're sharing it early because we want to learn where it works and where it falls short—just like we did with Claude Cowork." The comparison means that Anthropic had taken the same early-sharing approach with Claude Cowork itself.